A general counsel at a mid-sized manufacturer has been asked by her board what kinds of AI tooling exist for a department like hers. A friend at a law firm raised the same question over lunch, and she wonders whether one vendor's offering could cover both settings.

Anthropic's guide "Claude for the legal industry" describes the range in one sentence: the Claude ecosystem for legal spans connectors, plugins, partner MCP apps, and pre-built agent roles. It names three kinds of work that these pieces serve, which are in-house, law firm, and compliance work. Her department falls under the first and her friend's practice under the second. For her board memo, she can list the four components and attribute the description to Anthropic, noting that the plugins covered in the guide are published in an open-source GitHub repository.